Coverage limited to the records Arca mirrors, rather than every record in every database, is a stated condition of one Claude marketplace plugin for regulatory, clinical and scientific research. Searching is read-only, filters vary by data source, and missing metadata is reported. These limits apply to Arca Life Sciences, which appears in the marketplace under the title Arca FDA, Trials & PubMed.